A slow gateway or a local model can pause for longer than 5 minutes between chunks of a streamed answer, and Claude Code's body idle timeout then aborts the response because no bytes arrived. To switch that timeout off, set the environment variable `API_FORCE_IDLE_TIMEOUT` to `0`. This does not guarantee that every stall survives, because the independent stream watchdogs can still end a long silent pause. For the opposite goal, enforcing the timeout on all providers, use `1`.

```json
{
  "env": {
    "API_FORCE_IDLE_TIMEOUT": "0"
  }
}
```